Which effort level gives a pottery studio's kiln planner the most correct firing queues? The planner has Claude Sonnet 5.5 rank pieces by deadline and glaze temperature, using adaptive thinking and structured outputs (response text that is JSON matching a schema). Effort is the main control for how much the model thinks.

For multistep JSON tasks like this on Claude Sonnet 5.5, `xhigh` gives the highest accuracy with no extra prompting, and it uses more output tokens than `high`. The close alternative is `high` with this line ending the system prompt:

```text
Think the problem through before you answer.
```

At `high`, the line brings accuracy near the `xhigh` level for a modest increase in output tokens. Staying at `low` or `medium` and adding the line does raise accuracy, but not to what `high` reaches, and the growth in output tokens is larger at those two levels.